**Q: I'm new to all this, and setup for Agent Battle stopped on some Minecraft license variable. Surely Claude can just set that for me, since it's handling everything else?**

No, that step is yours. The Agent Battle workshop in anthropics/cwc-workshops needs the `MINECRAFT_EULA` environment variable set to `accept`, which records your agreement to Minecraft's end user license agreement (EULA). The `/cwc-setup` Claude Code command tells Claude to show you https://www.minecraft.net/eula and ask whether you agree. It forbids Claude from setting the variable on your behalf or assuming that you agree, because the user has to accept the EULA affirmatively.

If you have read it and agree, run this yourself:

```bash
export MINECRAFT_EULA=accept
```

Setup does not proceed until the variable is set.